# How to Fetch RBAC Group Members with curl

This procedure uses the List RBAC Group Members endpoint of the Claude API from a shell. It works for Claude Enterprise organizations, the only ones that have the RBAC Groups API.

**Step 1: Set the group ID.** The URL needs the `rbac_group_id` path parameter, a string that identifies the RBAC Group to inspect. Store it in a variable named `RBAC_GROUP_ID`.

**Step 2: Set the API key.** Put the key in `ANTHROPIC_API_KEY`. The request below sends it as a Bearer token in the `Authorization` header.

**Step 3: Send the request.**

```bash
curl https://api.anthropic.com/v1/organizations/rbac_groups/$RBAC_GROUP_ID/members \
    -H 'anthropic-version: 2026-10-21' \
    -H "Authorization: Bearer $ANTHROPIC_API_KEY"
```

The `anthropic-version` header is an optional string on this endpoint. The command above includes it with the value `2026-10-21`.

**Step 4: Read the members.** The members arrive in the `data` array. In a sample 200 response, one entry looks like this:

```json
{
  "created_at": "2024-10-30T23:58:27.427722Z",
  "email": "user@example.com",
  "rbac_group_id": "rbac_group_012rppKaSVsmTo6NqRDXQXNF",
  "type": "rbac_group_member",
  "user_id": "user_01WxYzAbCdEfGhJkMnPqRsTu"
}
```

Five fields appear in that entry: a `created_at` timestamp, the member's `email`, the `rbac_group_id` of the group, a `type` whose value is `rbac_group_member`, and a `user_id`.